`https://sts.amazonaws.com/` looks like an endpoint, but in a token from AWS STS `GetWebIdentityToken` it is the name of a claim. Four values sit under it: `aws_account`, `org_id`, `principal_id`, and any `request_tags` that the caller passed. A Claude federation rule, which maps tokens to an Anthropic service account in Workload Identity Federation (WIF), can match on those values with a Common Expression Language (CEL) `condition` when the role ARN and audience do not give fine enough control.